Task budgets on Claude Platform work at the level of the assistant turn. In a tool loop, where Claude calls tools and the application returns results, that turn spans every request up to Claude's full response. The budget hands Claude a target for all of that work together. Compare `max_tokens`, which limits one Claude API request at a time and so cannot bound a loop of five or ten requests. When an agent uses thinking with tools and the concern is the whole turn, the task budget is the feature that fits.